Developers who want a Windows application to feed its own audio into a Zoom Video SDK session, acting as a virtual microphone, can find full working C++ code in Anthropic's knowledge-work-plugins repository on GitHub. The partner-built Zoom plugin there (`partner-built/zoom-plugin`) carries it as the example titled "Send Raw Audio". For the official sample, that page names Zoom's own `VSDK_sendRawAudio`, which sits in the videosdk-windows-rawdata-sample repository.